**Why a small edit shows little gain from a newer model**

Suppose a developer compares models using only single-turn code edits and sees a modest difference between them. That result is consistent with how Claude Opus 5 behaves: it does easy tasks well, yet its margin over earlier models narrows on them. Harder work shows its strength. Features that touch several files, large refactors, and features built from end to end are the coding tasks on which Claude Opus 5 is strongest.